The Claude Code ROI guide in the anthropics/claude-code-monitoring-guide repository listed API prices for three models, each given per million input tokens and per million output tokens. Haiku 3.5 was $0.80/$4.00 and was described as the fastest and cheapest. Sonnet 4 was $3.00/$15.00 and was described as offering balanced performance. Opus 4 was $15.00/$75.00 and was described as the most capable.